**Before, during and after a coding agent incident**

Several recommendations in Anthropic's enterprise guide to securing coding agents can be arranged by when they matter in an incident.

**Before: limit what the agent holds.** The guide's warning has two halves. An agent can leak anything it can read, a long-lived AWS access key or GitHub token included, and a compromised or overeager agent can misuse anything it is able to do. Credentials given to an agent should be short-lived and scoped to the task or job rather than matching the developer's full access.

**During: let the environment cap the damage.** Blast radius is how far an incident can reach, and bounding it limits severity and therefore risk. The guide accepts kernel-level sandboxing that admins can require and set to fail closed, or an isolated VM for each session, together with egress allowlisting at the network layer. It treats "The agent is instructed not to leave the working directory" as a weak answer.

**After: work out who did what.** An agent in Claude Code runs by default under the identity of the developer overseeing it. Most logs outside Claude Code show only the developer's name. Responders may therefore need to distinguish the agent's actions from the developer's in order to respond appropriately.

**After: reconstruct the event.** The ability to rebuild an incident serves compliance and helps improve security over time. A provider's good answer, according to the guide, consists of session telemetry export, an audit API (Enterprise), and known gaps that are named. "Logs are available on request" is the weak version.